Secure identity architecture and BFF patterns are two of the topics that one Claude Code plugin addresses, alongside token management and IdentityServer. Its coverage also takes in the OAuth/OIDC protocols and both authentication and authorization in ASP.NET Core. All six areas are named in the claude.com marketplace listing for Duende Agent Skills, the plugin of Duende development skills and agents identified as `duende-skills`.